Rafael, a data engineer, worries that a single document covering orders, customers and products would grow too long to search. The example output of the `data-context-extractor` skill, part of the `data` plugin in Anthropic's repository anthropics/knowledge-work-plugins, splits the material. It has one main `SKILL.md` plus a reference file for each domain. A table in `SKILL.md` titled Knowledge Base Navigation links them, with the columns Domain, Reference File and Use For. For the fictional company ShopCo it reads:

```markdown
| Domain | Reference File | Use For |
|---|---|---|
| Orders | `references/orders.md` | Order tables, GMV/NMV calculations |
| Customers | `references/customers.md` | User/customer entities, LTV, cohorts |
| Products | `references/products.md` | Catalog, inventory, categories |
```

A question about inventory therefore points to `references/products.md`, and a question about cohorts points to `references/customers.md`.